**Can I upload a modified BAA in the Claude Console to get HIPAA-ready Claude API access?**

The Console path is for Anthropic's standard Business Associate Agreement (BAA), which eligible organizations can accept there directly. When your organization requires a negotiated or custom BAA, contact the Anthropic sales team at `claude.com/contact-sales` instead. On that route, Anthropic executes the BAA and enables HIPAA readiness for your organization.

Two limits apply on either path. HIPAA readiness is enforced at the organization level, so general-purpose API access belongs in a separate organization. And an organization can't turn it on if Anthropic has a record that the organization doesn't process protected health information (PHI), which Anthropic adds when your company makes that confirmation to get Enterprise Frontier Safeguards.